If you want to see how Claude Code intends to tackle a task before any file is changed or any command is run, switch it into a state where Claude only explores, explains and proposes. Type `/plan`, with a description of the task if you like, or toggle with Shift+Tab, keeping in mind that keyboard shortcuts differ a little between terminals and IDEs. This read-only state is plan mode.